**Q: Where does Anthropic's lesson differentiation skill keep its guidance for English classes?**

It is in `references/ela.md`, inside the `k12-lesson-differentiation` skill in Anthropic's k12-teacher-skills GitHub repository. The full path is `plugin/skills/k12-lesson-differentiation/references/ela.md`. The file is titled "ELA — differentiation pedagogy", ELA meaning English language arts, and the skill loads it when the subject of a lesson is ela. The skill adapts an existing lesson into tiered versions for students below, at and above proficiency level. The ELA file supplies the differentiation rules for that work and tells Claude to apply all eight of them to every differentiated lesson.